Splitting the Claude bill by key, the bookkeeper of a greeting-card startup finds a chunk of usage that belongs to no key at all. The designers often try prompts in the Claude Console, and one nightly job signs in without a stored secret.

Both sources explain the gap. The Usage and Cost Analytics API, which is in beta, reports `api_key_id: null` for any request made without an API key. Requests from the Claude Console are one example. Requests with a Workload Identity Federation token, a short-lived credential used in place of a long-lived key, are another.

The nightly job can still be identified through the `actor` dimension, which names who a request is attributed to. For a Workload Identity Federation token, the `actor` is the service account that the token acts as. Sending `group_by[]=actor` together with `group_by[]=api_key_id` separates the keyless rows by identity.